**Q: Why did the version number on my Claude Managed Agents agent change after I edited its instructions?**

Agents in Claude Managed Agents are versioned, and the agent object is immutable per version. Any update that changes the agent therefore creates a new version instead of altering the existing one. Your edit to the system prompt was such a change. In the PHP SDK, where these calls sit under `beta`, the update result carries the new number:

```php
$updatedAgent = $client->beta->agents->update(
    $agent->id,
    version: $agent->version,
    system: 'You are a helpful coding agent. Always write tests.',
);
echo "New version: {$updatedAgent->version}\n";
```

To see every version the agent has, call `$client->beta->agents->versions->list($agent->id)`.